**Q: Where would I even detect `invalid_tool_input`?**

A teammate says to watch for it when Claude calls tools from code. My handler only checks HTTP status codes. Enough?

**A:** No, you need to inspect the response content too. With programmatic tool calling on the Claude API, Claude runs code in the code execution container (tool version `code_execution_20260120` or later) and calls your tools from it. The `invalid_tool_input` value appears as the `error_code` on a `code_execution_tool_result` error block inside the response. It means that the parameters passed to the code execution tool were invalid.

Compare that with the `invalid_request_error` raised when `tool_choice` names a tool lacking `"direct"` in `allowed_callers`. That one does come back as an HTTP 400 error response, so your handler should cover both places.